**Asking a quick question without growing the Claude Code conversation**

Partway through a task, you might forget a detail, such as which config file came up earlier, and want an answer without making the question part of the session's history. Claude Code handles this with side questions, which concern the work in progress but stay out of the conversation history. The command that asks one is `/btw`, used like this:

```
/btw what was the name of that config file again?
```